`read:org_audit` and `read:ip_allowlist` both let an Enterprise Admin API key read a Claude Enterprise organization's IP allowlist through the Admin API (beta), but they differ in breadth. `read:ip_allowlist` allows reading the list. `read:org_audit` allows reading the list and other organization data as well. Neither scope permits a write. Among the three scopes that reach the allowlist, only `write:ip_allowlist` can replace the list, and it includes reading.